A site reliability engineer named Gwen compares her MCP server's access logs with the numbers in the Claude developer portal. The logs show far more activity, and she starts drafting a bug report about undercounting.

The gap has an ordinary explanation. The beta metrics for a server listed in the Claude directory measure only traffic from Claude: claude.ai, Claude Desktop, Claude Code, and other Claude surfaces. Connections people make to her server from other MCP clients aren't visible to Anthropic and aren't counted. The same goes for local servers running on a user's own machine. Her own logs can therefore show activity the dashboard at claude.ai/directory/manage doesn't. For a picture that includes non-Claude clients, Gwen should keep relying on her server logs and read the portal as the Claude portion.